# Credits and limit resets when a Claude plan is cancelled

A person who cancels a paid Claude plan may still hold three kinds of unused value: purchased usage credits, monthly API credits, and limit resets. Each follows its own rule.

**Usage credits** are bought by the subscriber. Cancelling a Pro, Max, or Ultra subscription does not return the money spent on them. The balance remains on the account, but it can be spent only while a paid plan is active. An account with no paid plan can therefore hold usage credits that it is unable to use.

**Monthly API credits** come included with Max, Ultra, and Team plans. Because nobody purchases them, they cannot be refunded, and they expire when each billing cycle ends. Two events stop new monthly credits from being issued: cancelling the plan and receiving a refund for it. In either case, the credits already on hand can still be spent up to their expiry.

**Limit resets** that remain unused should be used before the plan ends. Anthropic cannot guarantee that they will be available to someone who later resubscribes.

| Item | Effect of cancelling |
|---|---|
| Purchased usage credits | Not refunded; the balance stays and requires an active paid plan to use |
| Monthly API credits (Max, Ultra, Team) | Not refundable; new ones stop, and existing ones work until they expire |
| Unused limit resets | Not guaranteed to be there after resubscribing |